# Worked Example: Adding an Image-Processing Notebook to Claude Cookbooks

Suppose a first-time contributor with the username `jdoe` wants to add a notebook on image processing to Claude Cookbooks (anthropics/claude-cookbooks). The repository's CLAUDE.md file sets out the conventions that apply.

**The branch.** Branch names follow `<username>/<feature-description>`, so `jdoe/image-processing-notebook` fits.

**Step 1: create the notebook in the appropriate directory.** Vision and image processing belong in `multimodal/`. The other directories serve different purposes:

- `capabilities/`: core Claude capabilities such as RAG and classification
- `evals/`: model evaluation patterns and benchmarks
- `skills/`: advanced skill-based notebooks
- `tool_use/`: tool use and integration patterns
- `misc/`: batch processing, caching and utilities
- `third_party/`: Pinecone, Voyage and LlamaIndex integrations
- `extended_thinking/`: extended reasoning patterns
- `scripts/`: validation scripts
- `.claude/`: Claude Code commands and skills

The notebook covers a single concept. The contributor tests that it runs top-to-bottom without errors and leaves the outputs in place, since outputs are kept intentionally for demonstration.

**Step 2: register it.** An entry goes into `registry.yaml` with a title, description, path, authors and categories.

**Step 3: record the author.** Because `jdoe` is a new contributor, author info is added to `authors.yaml`.

**Step 4: run quality checks and submit a PR.** Commit messages use the conventional commits format:

```
feat(scope): add new feature
fix(scope): fix bug
docs(scope): update documentation
style: lint/format
```

A new notebook matches the `feat(scope)` pattern, and a later bug fix to it matches `fix(scope)`.